Olu, a frontend developer, has a pull request ready and no idea whether the build system is healthy. His manager, meanwhile, wants a regular status report that doesn't flood the chat.

Anthropic's On-Call Kit, which puts Claude in a team's Slack incident channel, serves both. Anyone can ask for status on demand, for example "safe to merge?", and get an answer drawn from the open incident records and the health signals in `ONCALL.md`.

Standing status is opt-in via the `weather` skill. Its routine, a standing task Claude runs in the channel, writes a report every cycle to one linkable page and posts to the channel only on event gates. It always diffs against the last post the channel actually received, never against a report nobody saw. The manager can link to the page, while the channel hears only at those gates.